**Who controls pausing once risk detection is involved?**

*Curious how this splits up on self-hosted Claude Managed Agents. Can a teammate who edits agents enable automatic pause, or undo a pause?*

Three rules cover it. Turning on automatic pause, which lets risk detection pause an agent itself, is reserved for administrators. Manual pausing is broader: anyone who can update an agent can pause it and resume it. The exception depends on who did the pausing. If risk detection or an administrator paused the agent, only an administrator can resume it.

For example, a non-admin teammate with update access can pause an agent while editing it and resume it afterward. If risk detection pauses that same agent overnight, the teammate needs an administrator to bring it back.